For a clean 1080p master, the QuickDesign skill in the claude-plugins-community repository favors generating at that resolution from the start. It says that, in most cases, the output of Seedance R2V (reference-to-video) at 1080p is cleaner than 720p footage that has been enlarged afterwards. That comparison is why the skill tells users not to treat its Topaz upscaler, `topaz-video-upscale`, as a replacement for native 1080p generation.